# How to Style a Row of KPI Cards the build-dashboard Way

KPI cards are the boxes at the top of a dashboard that show headline numbers. These steps follow the CSS of the build-dashboard skill (`/build-dashboard`) in Anthropic's Data Analyst plugin, published in the GitHub repository anthropics/knowledge-work-plugins.

**1. Set the shared spacing.** Two variables control gaps and corners: `--gap: 16px` and `--radius: 8px`.

**2. Build the row as a CSS Grid.** Each column is at least 200px wide, and `auto-fit` decides how many columns fit.

```css
.kpi-row {
    display: grid;
    grid-template-columns: repeat(auto-fit, minmax(200px, 1fr));
    gap: var(--gap);
    margin-bottom: var(--gap);
}
```

Charts sit in a similar grid with a larger minimum, `repeat(auto-fit, minmax(400px, 1fr))`, and each chart canvas is limited to `max-height: 300px`.

**3. Apply the card style.** The same four declarations also style chart containers and the table section, with `--bg-card` supplying a white background.

```css
.kpi-card {
    background: var(--bg-card);
    border-radius: var(--radius);
    padding: 20px 24px;
    box-shadow: 0 1px 3px rgba(0, 0, 0, 0.08);
}
```

**4. Style the three text elements.** The label, `.kpi-label`, is 13px uppercase text in the secondary text color with 0.5px letter spacing. The number, `.kpi-value`, is 28px at font-weight 700. The change figure, `.kpi-change`, is 13px at font-weight 500.

**5. Color the change figure.** Adding the class `positive` to `.kpi-change` applies `--positive` (#28a745), and adding `negative` applies `--negative` (#dc3545). A third status color, `--neutral` (#6c757d), is also defined alongside those two.